Recording that a drug comes as a tablet is handled with a SNOMED CT code in the `fhir-developer` skill's FHIR R4 example:

```json
"form": {
  "coding": [{"system": "http://snomed.info/sct", "code": "385055001", "display": "Tablet"}]
}
```

The drug's identity is kept in a separate `code` element that uses RxNorm rather than SNOMED CT. Both elements belong to the Medication resource. The skill, included in Anthropic's Claude for Healthcare plugin, states in its resource examples reference that Medication has no fields that must be present.